**Questions and Answers About Campfire's Ember AI**

*What is Ember AI?*
Ember AI is the chat interface that the accounting software provider Campfire built on Claude. Users can query financial data in natural language, get audit support, and run flux analyses, which look at fluctuations in account figures, with detailed commentary.

*What platform is it part of?*
Campfire's Claude-powered platform includes invoicing, billing, revenue accounting, financial statements, and AI-powered conversational reporting. Ember AI is one of the key capabilities in that platform.

*Does it show how it reached an answer?*
Yes. According to Anthropic's case study of Campfire, Ember lays out its logic and reasoning, shows its work, and supplies the source data. The case study describes this as a critical requirement for accounting professionals.

*Was it meant to stay within accounting teams?*
Campfire's roadmap, as the case study described it, extended beyond accounting. The company planned to make Ember AI available to heads of departments on non-finance teams, with sales, engineering, and marketing given as examples, through integrations with platforms like Slack. The conversational interface is what makes those integrations possible. The case study presents this expansion as a plan.

*What larger goal does it serve?*
John Glasgow, Campfire's CEO and Founder, stated it directly: "Our ultimate goal is to elevate the accounting profession." By automating the routine and repetitive parts of accounting work, Campfire aims to turn accountants from number-crunchers into strategic advisors who concentrate on driving business growth and making high-impact financial decisions.